A crossword-generator startup keeps two exports in its `.envrc` file: an older `ANTHROPIC_API_KEY` and a newly added `ANTHROPIC_AUTH_TOKEN`. Kofi assumed that the newer line would take over, yet Terraform keeps acting as the old key.

The Anthropic Terraform provider stops at the first credential that it finds. His provider block sets no `profile`, `api_key` or `auth_token`, so the search moves on to the environment, where `ANTHROPIC_API_KEY` is checked before `ANTHROPIC_AUTH_TOKEN`. The order of lines in his file plays no part.

Kofi can unset `ANTHROPIC_API_KEY` so that the token is found, or put `auth_token` in the provider block, which outranks every variable. Exporting `ANTHROPIC_PROFILE` would not help while either variable is present. The profile that it names, then the federation environment variables, then the active profile, are all tried later, in that sequence.